**`Id` or `ID`? Check the ending before you type it**

Java ends the name with a lowercase d, in `userProfileId`. PHP capitalizes both letters, in `userProfileID`. C# and Go also capitalize the first letter of the whole name, which gives `UserProfileID`. All three spellings are SDK forms of one parameter, the one that assigns a customer-held Enterprise Frontier Safeguards (EFS) bucket to its customer when you call `POST /v1/organizations/external_storage` on Claude Platform: `user_profile_id`.